A podcast editing assistant on the Claude API rebuilds its tool list from scratch on every turn, dropping the noise-removal tool once a track is clean. Its developer finds that each time the list changes, an hour-long session loses all of its cached input.

The cause is where tools sit in the prompt. Prompt caching works on the prefix of a request, and the `tools` array is at the very front of that prefix. Editing `tools` therefore invalidates the entire cache, including the cached conversation that follows it. This is why `tools` normally stays fixed for the lifetime of a conversation.

The developer should build `tools` once and resend it unchanged. If the set really has to vary, mid-conversation tool changes (beta, on supported models such as Claude Opus 5.5 but not Claude Sonnet 5) add or remove tools between turns while the cached prefix survives.